The runner of a Claude API eval, meaning the code that executes each case and records the outcome, needs explicit handling for six events that are not model answers:

- a timeout
- an API or rate-limit error that remains after retries
- an unparseable output
- a response cut off at `max_tokens`
- a tool that threw
- a grader that itself failed

If any of these is silently scored as 0, or as a pass, and mixed in with real answers, the headline score is contaminated.